Before sending requests to the Claude API from a terminal, the `ant` CLI needs credentials. One way to obtain them is a browser-based OAuth sign-in against the Claude Console, after which the credentials are kept locally and the CLI draws on them for its API calls. The command that starts this flow is `ant auth login`.